**Q: If I only ask Claude for Manufacturing for the downtime section, the lockout warnings get skipped, don't they?**

They don't. In the `daily-production-report` skill, the `safety:` lines from the lockout script, `pulse_compute.py`, lead both the reply and the page, word for word without the prefix, even when the request picks sections.

That script reads files only. The skill therefore tells Claude to add, above its lines, one line for each other machine that a CMMS (maintenance system) connector or a diagnosis in the conversation puts on *The lockout list* or *Down or under repair*:

```
Lock out <machine> before anyone works on it. Precaution, not a finding: <record> on <date> records "<its words>".
```